# Questions about where Claude Code reads its usage-report Project

Claude Code can name a claude.ai Project so that an eligible Enterprise organization's usage reports group usage under it. These questions concern the two settings involved, `attributionProject` and `attributionProjectPolicy`.

**I started Claude Code in a subfolder. Does the repository root's Project still count?**
On v2.1.339 or later it can. If the subfolder's `.claude/settings.json` sets `attributionProject`, that value beats any in the Git checkout's root folder. Otherwise Claude Code can take one from `.claude/settings.json` in a folder higher up, stopping at the root. Other keys don't work this way.

**Why would the upward lookup fail on my Mac?**
On macOS and Linux, Claude Code skips the repository's settings files above your starting subfolder when a different operating system account owns the repository.

**Can I set the organization default in my own settings?**
No. `attributionProjectPolicy` belongs in managed settings. It has no effect in user, project or local settings, when passed through `--settings`, or in the user-writable HKCU registry on Windows.

**My interactive startup line says `ignored the invalid`. What happened?**
The value named in the line wasn't valid, so Claude Code used the next source in its order. That value needs correcting.

**What about a line that opens with `No claude.ai Project for usage reports`?**
The value isn't a Project UUID or Project ID. The correct text sits in the Project's address between `/project/` and any question mark. If the line points you to your administrator, ask them to fix the value in managed settings or the organization default.